**Q: With claude-for-manufacturing, the only thing that stops `quote-build` from quoting an entire inquiry is the estimator declining it, correct?**

A decline is one of three such cases. The plugin's intake form contract, which defines the form `customer-inquiry-intake` passes to `quote-build`, blocks the whole inquiry when:

- **`bid_decision_state` is `declined`.** The estimator has declined the inquiry, and reopening it is a new decision, not a quote.
- **`inquiry_state` is `superseded`.** A later revision of the inquiry exists, and that revision is the one to quote.
- **`field_sources` is absent.** This object maps each field to the file and page it came from, and without that provenance the estimator cannot verify anything.